A developer publishes a starter kit for wedding-planning agents. In it, Claude Sonnet 5.5 keeps chatting with a couple while a seating chart takes minutes to compute. Someone opens an issue asking whether that background mode is HIPAA eligible.

The answer is no. The mode is built on async tools on the Messages API: the app declares the wait tool in `tools`, answers the slow call with a `tool_result` block whose `status` is `"running"`, and sends the outcome later. Requests to `/v1/messages` that include the wait tool or `status: "running"` results are not eligible for HIPAA, so anyone who needs that eligibility can't rely on the feature.

Zero data retention (ZDR) is a separate status. Async tools are ZDR eligible, with restrictions for Covered Models, though a message thread isn't. ZDR eligibility doesn't make them HIPAA eligible.